Autocomplete is confusing a developer at a pottery-supply shop. After typing `using Anthropic;` in the C# project behind the glaze-advice chatbot, she can see the main Claude client. A colleague asked her to also try Claude through Vertex, and no such client appears in the list.

That is how the Anthropic C# SDK is laid out. The `Anthropic` namespace holds `AnthropicClient` and the top-level options. Platform clients are kept elsewhere, each in its own namespace and each shipped as a separate NuGet package. `AnthropicVertexClient` is in `Anthropic.Vertex`, so she has to install its package and add a second `using` line.

```csharp
using Anthropic;        // AnthropicClient, top-level options
using Anthropic.Vertex; // AnthropicVertexClient (separate NuGet package)
```

The clients in `Anthropic.Bedrock`, `Anthropic.Foundry` and `Anthropic.Aws` follow the same arrangement.